An app that integrates with Zoom has to manage auth and tokens, receive webhooks and dispatch the events they carry, and call REST endpoints. Those three jobs are bundled into a single module client by Zoom Rivet, which supplies token orchestration, a webhook receiver with event dispatch, and typed endpoint wrappers. That three-part summary comes from the rivet-sdk skill, one of the skills in the partner-built Zoom plugin kept in the anthropics/knowledge-work-plugins repository on GitHub.